To check which hooks path, protocol list, gpg programs and signing mode apply to git commands in your `checkout` and `post-session` scripts, read the startup output of the Claude Code self-hosted runner. Runners at v2.1.280 or later show all four values on one line when they start. In self-hosted environments (a Team and Enterprise public beta), look for the prefix `[runner:git] lifecycle hooks:`.